**What actually gets covered in the Code with Claude session on Claude on AWS? I only have an hour free and don't want to sit through something I can't use.**

It should fit your hour, since the session is described as 45 minutes long. Its description lists three things that attendees do in that time. The first is to stand up Claude Code in Amazon Bedrock. The second is to teach Claude Code the conventions your team follows, using a CLAUDE.md file for that purpose. The third is to take the workflows you run every day and turn them into agent skills that can be reused. Each step is phrased as something the attendee does: setting up the tool, teaching it conventions and converting workflows into skills.